**I have two IDs, one starting with `apc_` and one with `capp_`. Which goes where when I fetch a Claude Tag Bundle credential?**

The `capp_` value identifies the Bundle, and the `apc_` value identifies the credential, which is a secret the Bundle holds for an outside service. The Get Bundle Credential endpoint of the Claude API's beta Claude Tag organization API takes both as string path parameters. `bundle_id` comes first, after `/bundles/`, and `credential_id` comes last, after `/credentials/`:

```
GET /v1/organizations/claude_tag/bundles/capp_011CZkZjLP1cWxj5EtMmdgbq/credentials/apc_01SvpyRQK3nN6eH9uhRA7n1q
```

The prefixes make a swap easy to spot: if the value after `/bundles/` begins with `apc_`, the two identifiers are in the wrong places.